**Workspace and Organization rate limits in the Claude Console**

Workspace rate limits and Organization rate limits are two levels of limiter in the Claude Console, where a Workspace is a collaborative space inside an organization. Anthropic always evaluates all applicable limiters, at both levels, for every request. As a result, a Workspace whose limits are unset is still subject to the limits of its Organization.